Comment-decision items are not compliance gaps, so they need a label that keeps them apart. The label is `item_type: ANPR` for an Advance Notice of Proposed Rulemaking or `item_type: RFI` for a Request for Information, written with the comment deadline into `~/.claude/plugins/config/claude-for-legal/regulatory-legal/comment-tracker.yaml`. Such items belong in the comment tracker rather than the gap tracker. When `gap-surfacer` meets one, it either applies the `gap_type` value `comment-decision` or, where the team routes these items separately, declines to ingest it. The logging is done by reg-feed-watcher, a skill in Anthropic's claude-for-legal regulatory-legal plugin.